**New to Claude here. How do I link my Gmail, and how will I know it worked?**

There are three steps:

1. Open the Connectors directory in claude.ai at claude.ai/customize/connectors.
2. Find **Gmail** and select it. On its page, select **Connect**, **Connect to Claude**, or **Add**, whichever one you see.
3. Sign in to your Google account and grant the permissions requested.

To confirm, look at your connectors list at claude.ai/customize/connectors/yours after sign-in returns you to Claude. Gmail should be listed there without a **Connect** button. On Team and Enterprise plans, an Owner or Primary Owner has to enable Gmail for your organization before it shows up in your list.